**Keeping large tool results out of context entirely**

There are two points at which an agent built on Claude can deal with oversized tool output. It can let results into the context window and remove the old ones afterward, which is what the Claude API's tool-result clearing does. Alternatively, the tools can be executed within a model-authored program so that the bulky output never reaches the window. This preventive approach is called programmatic tool calling (PTC).